**Q: I built a spreadsheet formula, standard rate times 1.1, for US-region Claude usage. Can I drag it down to the Amazon Bedrock row too?**

Don't. The 1.1x figure belongs to data residency pricing for `inference_geo: "us"` on Claude 4.6 and later models, and Amazon Bedrock isn't covered by it. Bedrock is a partner-operated platform with its own regional pricing. The same goes for Claude Models on Google Cloud (Google managed).

On both of those platforms the `inference_geo` parameter isn't applicable, because the endpoint URL or inference profile determines the inference region. Your formula is right for the first-party Claude API, Claude Platform on AWS and Claude Models on Google Cloud (Anthropic managed). Give the two Google Cloud offerings separate rows, since they are priced differently.